The team behind an accounting product notices that customers mostly want a handful of things, such as finding an invoice, while well over a hundred rarer operations still need to be reachable. Neither pure design feels right. The `build-mcp-server` skill in the mcp-server-dev plugin describes a hybrid for MCP (Model Context Protocol) servers: promote the 3–5 most-used actions to dedicated tools and keep the long tail behind search/execute. Search/execute means two tools, `search_actions`, which returns matching actions with IDs, descriptions and parameter schemas for a natural-language intent, and `execute_action`, which runs one by ID with a params object. The accounting team would give its few everyday actions their own tools and schemas and leave the rest in the server's internal catalog.